**Changing the refresh timings without breaking the safeguard**

A refresh that times out while waiting for its answer might still be running at `auth.claude.com`, so it must not be repeated. In Anthropic's Python refresh sample for Linked billing, a beta part of Claude Platform OAuth, that protection comes from the ordering of two numbers: the window for a second request (4 seconds) is shorter than the read timeout (10 seconds). The connect timeout is a separate 2 seconds. Anyone adjusting these values has to keep `SECOND_REQUEST_DEADLINE_SECONDS` under the read timeout passed to `httpx2.Timeout(10, connect=2)`.